An ad-analytics company finds a campaign report cut off mid-row, with a stale lock file beside it. The script writing that report was small, while another script in the thread was crunching click data.

The company runs Claude Managed Agents with async tools (beta, header `managed-agents-2026-04-01`) in a cloud environment. All the open scripts of a thread share one memory limit. Past it, the server ends one or more scripts, closes their open calls, and the agent gets an error. The script that ends might not be the one that passed the limit.

In a cloud environment, the server also ends that script's running command and any background processes the command started, just as when the agent ends a script. The command can't clean up, so locks and partly written files can remain. A retry should check for a leftover lock and rewrite the report from the start.